The Claude Fable family produced three different upgrade outcomes in Anthropic's measurements. Claude Fable 5.1 scored about the same as Claude Fable 5 on the SWE-bench Pro subset at default effort and cost 43% less per solved task. Claude Fable 5.2 at `high` effort solved more SWE-bench Pro problems than Claude Fable 5.1 but cost more per solved task. On a research benchmark the pattern reversed: Claude Fable 5.2 cost less per task than Claude Fable 5.1 at each effort level and scored lower.